**Q: Code review flagged my `"speed": "standard"` in a `BetaRefusalFallbackMiddleware` entry. I copied it from our server-side fallback config, where it works. What should it be?**

A: It should be `null`, which is `None` in Python. `BetaRefusalFallbackMiddleware` performs client-side fallback: the Claude SDK itself retries a refused request on another model. For that method, set `speed` to `null`, not `"standard"`, on each entry. The null removes `speed` from the retry, so a refused fast mode request is retried at standard speed.

```python
BetaRefusalFallbackMiddleware([{"model": "claude-opus-4-8", "speed": None}])
```

Apply this to every entry in the list. Deleting the field is not equivalent: on a fast mode request, an entry without `speed` retries at `"fast"`, which returns a 400 error on a model with no fast mode.